Rows from `GET /v1/organizations/analytics/usage`, part of Claude Platform's Usage and Cost Analytics API, divide token use into five fields:

```
uncached_input_tokens
cache_read_input_tokens
cache_creation.ephemeral_5m_input_tokens
cache_creation.ephemeral_1h_input_tokens
output_tokens
```

These cover uncached input, prompt cache reads, two kinds of cache creation, and output. They are exactly the quantities that cost-optimization levers, the changes made to reduce spend, act on.